To keep things simple, a developer at a craft brewery group plans to label claude.ai projects with cost codes once, on the last day of each quarter, just before finance pulls its report. The assumption is that the latest label will cover the whole quarter's spend.

Claude Enterprise project tags (beta) are counted by time, so that plan fails. A project tag is a label such as `cost_code` set to `CC-2075`, and usage in a project counts toward the value that the project had when the usage occurred. A tag counts in reports only from the time it is set. If a project's value changes from `CC-2075` to `CC-4410`, earlier usage stays under `CC-2075` and later usage goes under `CC-4410`. The developer should set tags through the Admin API when a project starts and update them as soon as its code changes.